# Rivet Common Issues: reading the symptom first

The Zoom plugin is a partner-built Claude plugin for planning, building and debugging Zoom integrations, kept in Anthropic's knowledge-work-plugins GitHub repository. Its Rivet SDK skill, `rivet-sdk`, includes a troubleshooting guide titled "Rivet Common Issues". The guide covers five problems and gives each one a symptom and a short list of checks: webhooks that never reach handlers, OAuth install or callback failures, multi-module runtime conflicts, API-only mode confusion, and sample parity mismatches.

Two of these problems can be hard to notice because part of the application appears to work. In the first, `client.start()` succeeds, yet no event callback ever fires. The guide files this under webhooks never reaching handlers, and among its checks are two about the endpoint URL entered in Marketplace: the URL must point to the correct module port, and it must include the `/zoom/events` suffix.

The second appears when several Rivet modules run together and one works while another silently fails. Here the guide lists three checks. Every module should use a unique port, event subscriptions should target the correct module's endpoint, and environment variables should not be accidentally shared with the wrong module.

A third problem comes from a configuration choice. When the receiver is disabled, as in API-only mode, OAuth expectations fail. The guide's explanation is that `disableReceiver: true` disables OAuth flow behavior.

The other two problems have their own symptoms. An OAuth install or callback failure shows up as failed install page redirects or callback errors, and a sample parity mismatch means that following a sample exactly still fails in one's own environment.